A podcast platform generates show notes with Claude. Its retry logic watches for HTTP 529. Since the team switched its own HTTP client to incremental delivery, some notes end mid-sentence at peak hours and the retry never fires.

With `"stream": true`, the Claude Messages API might occasionally report a failure inside the stream of server-sent events, as an event named `error`. During periods of high usage it can look like this:

```sse
event: error
data: {"type": "error", "error": {"type": "overloaded_error", "message": "Overloaded"}}
```

An `overloaded_error` is the condition that would normally correspond to HTTP 529 in a non-streaming request. It is only one example of an error that a stream can carry. The team's client needs a branch for `event: error` that reads `error.type` and treats `overloaded_error` the way the old code treated a 529.